A QA engineer, Sam, wrote "run the tests before finishing" in the notes for his team's coding agent. His warehouse-inventory project has two test suites, one of which needs extra setup, and the sentence says nothing about which command runs either.

Exact commands belong in CLAUDE.md, the context file that Claude reads at the start of every Claude Code session. The example file in Claude Academy's AI-native SDLC playbook, written for an insurer's customer portal, shows the pattern in its Commands section:

```markdown
## Commands
- Build: make build
- Test: make test (unit), make itest (integration, needs docker)
- Lint: make lint (runs in CI; fix before pushing)
- Run: make run (portal on :3000, claims-api on :8000)
```

Each bullet gives the literal command, and brackets carry usage notes such as a dependency on docker or the ports in use. Sam can replace his vague sentence with one line naming both suites and the setup the second needs.